**Watching subscription usage or gateway spend in Claude Code**

Two kinds of users can keep a usage figure in view at the bottom of Claude Code: claude.ai Pro, Max, and Ultra subscribers who want to see their rate limit usage, and people behind a Claude apps gateway with spend limits who want to see their spend. Both use a custom status line script, which reads JSON session data from stdin. Once the first API response has arrived, the numbers are in the `rate_limits` object. A Bash script reads one of them like this:

```bash
input=$(cat)
WEEK=$(echo "$input" | jq -r '.rate_limits.seven_day.used_percentage // empty')
```